# Troubleshooting: a gateway rejects every Claude Tag token

**Symptom.** You connected a gateway through Claude Tag's **Federated agent access**, and every request from Claude gets 401 or 403. Even the connection check's token, issued for the reserved agent called the **Control subject**, is refused.

**Cause.** One of the gateway's standard token checks holds a wrong value. Read the gateway's log of the failing check first, since that is the fastest route. If it logs nothing, go through the five checks below and compare them with the values that the **Connect a gateway** dialog shows before you enter an address.

1. **Audience.** `aud` is a JSON array holding one element: the gateway address as the console stored it, meaning `https://` plus the lowercase host, with no path or trailing slash. Verify it with your library's audience option, not by comparing the raw claim to a string.
2. **Issuer.** The value must be exactly `https://identity.anthropic.com/agents`. The bare host, another path, or a trailing slash rejects every token.
3. **Signing keys.** Fetch them from the JSON Web Key Set (JWKS) named in `https://identity.anthropic.com/agents/.well-known/openid-configuration`. Accept ES256 only, select the key by `kid`, and refetch the JWKS on an unknown `kid` before rejecting.
4. **Time.** Tokens expire 10 minutes after issue (`exp`) and are valid from 15 seconds before issue (`nbf`). Check `exp` with up to 60 seconds of clock skew, and confirm that the gateway's clock is right.
5. **Subject.** Accept your listed agents' full subjects plus the **Control subject**, or at minimum every subject that starts with your **Subject prefix**, `wimse://identity.anthropic.com/org/<your organization ID>/agent/`, including the `/agent/`. Leaving out the **Control subject** fails the connection check, and leaving out an agent rejects that agent's requests.